The Compliance API in a Claude Enterprise organization can be enabled only by the Primary Owner, who does so from Organization settings > API. This API lets the organization programmatically pull activity feed events, chat data, and file content. Linked organizations work differently: the parent organization's Primary Owner enables it for all of them, and when the parent is enrolled in Centralized Management, a parent Owner turns it on at admin.claude.com > API keys.